Hit classification is the step between searching and editing in a 0.x to 1.x upgrade of the `anthropic` Python SDK. Each search match gets one of four labels. An SDK call site is edited. A test is edited and must stay meaningful. A docs or README snippet or a notebook inside the upgrade's scope is edited too. An unrelated use of the same name, such as `urllib.parse`, is left as it is. Installed packages and vendored third-party code are never modified.